`tres-asset-balance-validation` is a skill in the TRES Finance plugin for Claude Code that validates the wallet balances held in TRES Finance against DeBank. The check covers token balances as well as positions in DeFi (decentralized finance) protocols. Results are delivered as an interactive HTML report and a PDF, with status badges of six kinds: match, minor, major, missing, untracked and position.